A rating that must stay between 1 and 5, a title capped at a set length, and a comment thread whose replies reuse the comment's own schema all ask for something the Claude API's structured outputs feature does not support. The rating needs numerical constraints (`minimum` and `maximum`, a group that also contains `multipleOf`). The title needs a string constraint (`maxLength`, paired with `minLength`). The thread needs a recursive schema. Complex array constraints are likewise unsupported when Claude's output is held to a JSON schema.